**When Claude's permission checker stops an action the team wants allowed**

While Claude works in Slack, its permission checker can flag or halt certain actions. An organization that has decided a particular action is acceptable can approve it ahead of time for the sessions in a given channel, workspace or the organization overall. Claude Tag calls these advance approvals auto mode allow rules, and they are set per scope in its admin settings on claude.ai.